A fixed standard of "good" lets builders judge every later iteration of a long-running agent, and it comes from doing the real task by hand and drawing on the domain expertise of customers and design partners. Keeping the build manageable takes traditional software discipline: begin with the simplest version that works, automate one piece at a time, and allow more complexity only when results justify it. Both are best practices from the team at Outtake, builders of the Recon Agent cyber investigator on Claude, who call the first one "be the agent first."